**MCP and sessions in the Claude Agent SDK**

MCP, short for Model Context Protocol, is how the Claude Agent SDK connects an agent to external tools and data sources. Sessions maintain context across exchanges, and a session can be resumed or forked later. These are Claude Code capabilities that the Agent SDK makes available to Python and TypeScript applications.